**How to recover from "transcript page too large" in the Compliance API**

Local sessions are those that run on users' machines. Their transcripts come from `GET /v1/compliance/apps/sessions/local/{session_id}/messages`, and a walk is one pass through a transcript's pages. For a very large session, this endpoint may refuse a page with HTTP 400. No other endpoint returns this error.

1. **Detect it by code.** Its type, `invalid_request_error`, is shared with the other 400s, and the message may be reworded. Test the error code, as in this Python helper:

```python
def page_too_large(status, body):
    details = body.get("error", {}).get("details") or {}
    return (
        status == 400
        and details.get("error_code") == "transcript_page_read_limit_exceeded"
    )
```

2. **Do not resend the request.** Retrying will not help.
3. **If the walk used `order=desc`, start over oldest first.** Drop `page`, and either omit `order` or send `order=asc`.
4. **Raise the client's request timeout to 5 minutes or more** for this walk. Shrinking `limit` is not a dependable way around the error.
5. **Follow `next_page` until it is `null`,** passing each value back as `page`.
6. **Deduplicate on `id`.** A message saved during the newest-first read carries the same `id` in the new walk.

Should an oldest-first request hit the same code, stop reading that session and do not retry. Retain the pages collected so far, mark the session incomplete and carry on with the remainder of the export. Then contact your Anthropic representative and give them the `request-id` response header from the failed call.